Reviewing a pull request, Amara notices that a teammate copied a listing call to attach a workspace to a telemetry target and left `destinationID` as the second argument. Both IDs are strings, so the Go compiler said nothing.

In Anthropic's Go SDK, the methods under `client.Organization.TelemetryDestinations.Workspaces` differ here. `List` takes the destination ID as its positional string argument, whereas `Add` and `Remove` take the workspace ID.

```go
ws, err := client.Organization.TelemetryDestinations.Workspaces.Add(ctx, workspaceID, addBody)
gone, err := client.Organization.TelemetryDestinations.Workspaces.Remove(ctx, workspaceID, removeBody)
```

Both call /v1/organizations/telemetry_destinations/{destination_id}/workspaces/{workspace_id}. `Add` uses POST, takes an `anthropic.OrganizationTelemetryDestinationWorkspaceAddParams` body, and returns `*anthropic.TelemetryDestinationWorkspace`. `Remove` uses DELETE, takes an `anthropic.OrganizationTelemetryDestinationWorkspaceRemoveParams` body, and returns `*anthropic.DeletedTelemetryDestinationWorkspace`. Amara asks for `workspaceID` in that position.